Priya runs a small platform team. She has Claude Code telemetry flowing into her logging backend, but she wants to read what the API actually sent back during a session, and none of her events contain it.

Claude Code has an OpenTelemetry (OTel) event for this purpose: `claude_code.api_response_body`, whose `event.name` attribute is `"api_response_body"`. It is logged for successful API responses, and only when the `OTEL_LOG_RAW_API_BODIES` environment variable is set. Turning on telemetry and a logs exporter is not enough.

```bash
export CLAUDE_CODE_ENABLE_TELEMETRY=1
export OTEL_LOGS_EXPORTER=otlp
export OTEL_EXPORTER_OTLP_PROTOCOL=grpc
export OTEL_EXPORTER_OTLP_ENDPOINT=http://localhost:4317
export OTEL_LOG_RAW_API_BODIES=1
claude
```

The value `1` puts the response inline in the event, while `file:<dir>` writes it to a file. When an API request fails, Priya should look for `claude_code.api_error` instead, because the response body event covers successful responses.